Noor works on a sunny balcony in the morning and in a dim room at night, and none of Claude Code's stock looks suits both. She has been swapping her terminal's color profile twice a day. Her team would also like a shared look in the company colors.

Named custom themes cover both wishes. Claude Code 2.1.118, released April 23, 2026, let users create and switch between named custom themes from the `/theme` command. Those who preferred an editor could hand-edit JSON files in `~/.claude/themes/`. Plugins could also ship themes through a `themes/` directory.

Noor can create a morning theme and a night theme in `/theme` and switch between them there. For the team look, she can place the theme in a plugin's `themes/` directory and share that plugin.